In `/claude-api hillclimb`, the test-score delta is the result that leads the closing report. The workflow improves a Claude-powered app in rounds: run a fixed eval, read the failures, change the codebase, run again. Its headline gives the score on the held-out test cases at baseline, the score on those cases at the winning round, a confidence interval for each, and the difference between them. Improvement on the train split, the cases read while iterating, is included only as supporting detail. If the run used no split, the whole-set delta is reported and labelled directional.